**Q: What's Geekbot in the Claude marketplace?**

Geekbot is listed at claude.com/marketplace/plugins/geekbot under the tagline "Run standups and polls". The listing describes what it offers in one line: running async standups, team updates, check-ins, polls and surveys, and getting progress summaries, all in Slack and Microsoft Teams. An async standup is one where people give their updates on their own time instead of meeting live. The page carries an "Add to Claude" button for connecting it, and it notes that the feature requires a Geekbot paid plan.